`safeguards_storage` is a field on a Workspace in Anthropic's API, and `none` is the value of it that is meant for zero data retention. The Anthropic TypeScript SDK added `none` to the values of `safeguards_storage` in version 1.23.0, which was released on 2026-12-18.